Per-request logging for a pub quiz question generator records two numbers, input tokens and output tokens. Since Claude began verifying answers online, the logged spend has run lower than actual spend.

The log misses a charge. Usage of Claude's web search tool is billed in addition to token usage, and the Messages API reports it in the same `usage` object as the token counts. A response with one search looks like this:

```json
{
  "usage": {
    "input_tokens": 105,
    "output_tokens": 6039,
    "cache_read_input_tokens": 7123,
    "cache_creation_input_tokens": 7345,
    "server_tool_use": {
      "web_search_requests": 1
    }
  }
}
```

The developer adds a column for `server_tool_use.web_search_requests` and prices it at the Claude API rate of $10 USD per 1,000 searches. The two cache token fields shown above are also absent from the old log.